A structural biologist reviewing a colleague's binder campaign wants to know which part of the target protein was chosen for binding and on what grounds. In binder-gauntlet, from Anthropic's `anthropics/life-sciences` repository, that record comes from step 0, target preparation, which runs on CPU. Its inputs are the target's FASTA sequence file, the public structures, and the alignment if the user built one. Claude Code trims the construct, picks the site, and writes `target/README.md` with the residues chosen and why. The output of the step is the `target/` folder, so the reviewer opens `target/README.md` to read the choice and the reasoning. If the campaign runs on a cluster, `target/` and `TOOLS.md` (the file recording how each tool is invoked) are then copied onto the work volume.